`previewFormat: "html"`, set under `toolConfig.askUserQuestion` in the TypeScript Claude Agent SDK, fills the `preview` field of an `AskUserQuestion` option with a styled `<div>` fragment. `AskUserQuestion` is Claude's tool for clarifying questions. The SDK rejects `<script>`, `<style>` and `<!DOCTYPE>` before the `canUseTool` callback runs. An option with such a preview looks like this:

```json
{
  "label": "Compact",
  "description": "Title and metric value only",
  "preview": "<div style=\"padding:12px;border:1px solid #ddd;border-radius:8px\"><div style=\"font-size:12px;color:#666\">Active users</div><div style=\"font-size:28px;font-weight:600\">1,284</div></div>"
}
```